**Q: I usually have four Claude Code terminals open at once, and I keep typing into the wrong one. Is there any way to tell them apart at a glance?**

Two additions in Claude Code 2.1.75 (March 13, 2026) help with this, and both affect the prompt bar.

The first was the `/color` command, added for all users, which sets a prompt-bar color for your session. Give each terminal a different color and they become easy to distinguish.

The second concerned `/rename`. That release began displaying the session name on the prompt bar when you use `/rename`, so the name you chose is visible where you type. Using both gives each session its own color and its own label.